Priya chairs an English department and is wary of planning software. Before she recommends anything to colleagues, she asks two questions: what does a teacher get back, and who has the final say over what students see?

Claude for Teachers has a direct answer to each. A teacher hands Claude one folder of class data containing scores, attendance and grouping notes. Claude comes back with two things: a class report, and a lesson that gives each group of students the personalized work they need. The teacher then decides what reaches the classroom. One of Priya's colleagues could read the report, look over the lesson and choose to teach only the parts that suit her students. Verified US K-12 educators can use Claude for Teachers free.